**Q: Do my repo's hooks and deny rules get enforced in Claude Code cloud sessions?**

Yes, under conditions. The hooks in your repo's `.claude/settings.json`, together with its `deny` and `ask` permission rules, come along in the clone. They apply in a Claude Code cloud session when the session started with one repository and no other repository has been added since.

They don't apply that way in Claude Tag sessions, or in the sessions that load less repository configuration: cloud threads in a project, PR Steward sessions, and Approvals classifier runs. The `allow` rules in that same file are handled differently, and they aren't available in an Anthropic-hosted environment.